A logo first, a phrase second, and a link wrapped around both: that is how Anthropic's sample builds the sign-in button for Claude Platform OAuth, a service in beta. The wrapper is an anchor whose class is `claude-button`, and the logo is SVG markup placed directly inside it. Here the long path data is replaced by dots:

```html
<a class="claude-button" href="/auth/claude">
  <svg xmlns="http://www.w3.org/2000/svg" viewBox="0 0 24 24" width="20" height="20" aria-hidden="true">
    <path fill="#D97757" d="..."/>
  </svg>
  Sign in with Claude
</a>
```